Someone who opens a chronology file later should be able to tell whether its entries came from privilege-screened material. That is possible when the screening decision has been forced into the record, so the file carries its own provenance. A mere warning would not achieve this, since it is read once and then forgotten. This reasoning is given for the Step 0 privilege gate in the `/chronology` skill, part of the litigation-legal plugin in Anthropic's claude-for-legal GitHub repository.